**Q: I keep telling Claude in our event-planning channel to link back to the spreadsheet in its answers. Can I make that stick so I stop repeating myself?**

Yes. With Claude Tag, Claude can remember important details and save the instructions you give it as it follows along in a channel of a team workspace like Slack. Tell it something like this:

"Remember for this channel: include links directly to the source information in the event spreadsheet when answering questions."

Claude saves that instruction, so you don't have to explain the same thing over and over again. Claude Tag is available for Team and Enterprise accounts.